**Two ways to misjudge how much traffic lacks a customer ID**

You can be misled in two ways when using the beta Usage and Cost Analytics API, available for this on the Claude API and Claude Models on Google Cloud (Anthropic managed). First, non-request usage like code execution container time lands among unattributed usage. Adding `product` as a grouping and skipping rows with a `null` `product` separates it. Second, a report with no per-customer rows might simply be leaving out your user profiles, which calls for other checks, such as testing a malformed ID. Both concern the row whose `user_profile_id` is `null`.